**Messages API versus Message Batches: when an invalid ID is reported**

The Messages API and Message Batches report a bad user profile ID, the `uprof_` value naming an end customer, at different moments. A direct Claude API request fails at once with a `400` of type `invalid_request_error`. Batch creation looks only at the ID's format, except in a workspace that has a user profile attached. When the ID is well formed but would fail the rest of the check, the batch is created anyway, and every request in it ends with an `errored` result containing an `invalid_request_error`.